A reply that is cut off late in a long Claude API conversation can be the result of accumulated history. Every earlier user message and response is kept in full and sent again with the newest message, and each new response joins what the next turn must carry. Eventually the context window limit is close enough to truncate the output. This cycle of an input phase followed by an output phase is the input-output flow of each turn.